**Retired configuration spellings in Claude Desktop**

`inferenceGatewayAuthScheme: "auto"`, `ask-session`, header maps written as a string or list, the older `managedMcpServers` entry forms and the `orgPluginSettings` record form all stopped being accepted by Claude Desktop on October 7, 2026. Version 2.37337.1 (2026-10-13) then removed their deprecation notices. From that release, such a value was reported like any other invalid value.